# Design note: launchers and replaced policy on Claude Desktop SSH hosts

Setting Claude Desktop's `sshHostSandboxUnavailable` to `refuse` stops an SSH Code session when the sandbox from the organization's policy can't start on the host. That works when the policy reaches Claude Code, and two host arrangements affect whether it does.

**Launchers.** A launcher is a program on the host through which Claude Code is started. With `claudeCodeProcessWrapperEnabled` on, a launcher that finds Claude Code itself cuts the session off from the policy's sandbox settings, and no value of `parentSettingsBehavior` changes that. A launcher named in `processWrapper` in the host's managed settings behaves differently: `refuse` applies through it when three conditions hold. Those settings set `"merge"`, no server-managed or gateway settings apply, and the launcher passes its arguments on.

**Replaced policy.** Claude Code managed settings on the host displace the Claude Desktop policy unless their `parentSettingsBehavior` is `"merge"`, and a policy helper's settings displace it in either case. `refuse` then has effect only if settings on the host turn a sandbox on. Server-managed and gateway settings can displace the policy on all hosts, whether a host has no managed settings or already merges.

**Design consequence.** For a self-locating launcher, the single way to require a sandbox is a Bash sandboxing policy in Claude Code's own managed policy. Its scope is wide, since every Claude Code that reads it follows it, including one run in a terminal. The settings written for it also replace the Claude Desktop policy unless they include `parentSettingsBehavior` set to `"merge"`.